**How to fill in open items in an employment-legal expansion tracker**

These steps follow the international-expansion skill of the employment-legal plugin in Anthropic's claude-for-legal repository, which tells Claude how to record the work of hiring in a new country.

1. Create the tracker as a new file at `~/.claude/plugins/config/claude-for-legal/employment-legal/expansion-[country-slug].yaml`. It persists across sessions.
2. Collect every action identified in Steps 2-4 of the skill's workflow: the framing of employer of record versus entity, the questions for each internal function, and the briefing request for outside counsel.
3. Write one entry under `open_items` for each action. Do not merge several actions into one entry, because each item should be completable and attributable to a single owner.
4. Give each entry the shape below.

```yaml
open_items:
  - id: 1
    category: [structure / tax / finance / hr / outside-counsel / compliance]
    item: "[what needs to happen]"
    owner: "[function or person]"
    status: [open / in-progress / done / blocked]
    due: [ISO date or null]
    questions:
      - "[specific question drafted in Steps 2-4]"
    notes: ""
```

5. Pick `category` from the six allowed values: structure, tax, finance, hr, outside-counsel or compliance.
6. Set `status` to one of four values: open, in-progress, done or blocked.
7. State what needs to happen in `item`, and name a function or a person in `owner`. Use an ISO date for `due`, or null.
8. Copy the specific questions drafted earlier in the workflow into `questions`. The `notes` field is an empty string in the template.